**Q: We're setting up Claude Desktop on a third-party provider. What can it do on the web, and what controls that?**

Claude Desktop ships with two built-in web tools. Web Search sends a query to a search engine and gives back ranked results. Web Fetch pulls down the contents of one specific URL.

In Claude Desktop on third-party (3P), your configuration governs both, but through different controls. Whether search is available depends on the inference provider you configured. What fetch can reach depends on the egress allowlist, meaning the set of hosts an administrator permits. If you route Web Fetch through your organization's own MCP server, fetch depends on that server instead.